Out of habit, backend developer Olek presses Ctrl+S in Claude Code, the default key for `chat:stash`. In the screen opened by `claude agents`, though, the same press rearranges his list of sessions, and he suspects his configuration is broken.

Nothing is wrong. That screen is agent view, which has its own keybinding context, `Agents` (v2.1.257 or later). While agent view is open, Claude Code uses the `Agents` binding for any key that context binds and ignores a `Chat` or `Global` binding on the same key. Ctrl+S is bound there to `agents:switchView`, so it switches the session grouping between state and directory and does not trigger `chat:stash`.

The same precedence covers Olek's own shortcuts in `~/.claude/keybindings.json`. If he assigns Ctrl+T to something in a `Global` block, agent view still treats Ctrl+T as `agents:togglePin`, because the `Agents` context binds that key.